The Claude Science desktop app on macOS starts its sandboxed analysis processes as ordinary child processes. Host-level endpoint detection and response (EDR) tools on the Mac can therefore see them. The sandbox is local, meaning the analysis code runs on the member's computer. This applies to the standalone app, which has closed: access ended on December 16, 2026, or January 8, 2027 for Enterprise, and Claude Science has moved into Claude.